**Flags of the oc-status skill**

The oc-status skill, which drafts status emails to outside counsel in Anthropic's litigation-legal plugin (anthropics/claude-for-legal), accepts three flags. Its argument hint lists them:

```
argument-hint: "[--all | --slug=foo | --no-gmail]"
```

With `--all`, it drafts for every active matter regardless of recency. With `--slug=[slug]`, where the slug identifies a matter, it drafts for that one matter only, as an ad-hoc request. With `--no-gmail`, it skips creating Gmail drafts even if the Gmail MCP integration is available.